Consider a support chat built on the Claude API, where a customer sits waiting for each task to finish. The matching limit counts seconds: show the model the elapsed time and enforce a task timeout in code. If the danger were an agent repeating calls without finishing, the limit would count calls. Overlong replies would point to a token limit instead, such as `max_tokens` or a task budget.